In-house counsel who own many litigation matters at once need a single summary of how risk is spread, which deadlines are coming, which matters have gone stale, what the materiality totals are, how matters divide by stage and which anomalies deserve a flag. Anthropic's claude-for-legal repository on GitHub provides that summary through its litigation-legal plugin, in the portfolio-status skill, invoked as `/portfolio-status`.